**Q: I'm a recruiter and my company pays for Ravio. I believe that's enough to use the Ravio MCP in Claude. Correct?**

Yes, as long as your role in Ravio is Recruiter. The Ravio MCP, which is Ravio's connector in the Claude marketplace, requires a paid Ravio plan together with one of four roles: Admin, HR, Market Analyst, or Recruiter. Both conditions apply, so a paid plan without one of those roles falls short of the requirement. Ravio's listing says that the connector securely connects Claude to Ravio's compensation benchmark data alongside your own pay and salary bands. That means Claude can work with Ravio's benchmarks and your company's pay information in the same conversation.